A supervising professor in a law school clinic knows the law and wants to learn where a case stands and what the student needs. A useful briefing therefore gives the procedural posture, work done since the last check-in, a table of coming deadlines and hearings with columns for date, what and action-needed-by date, the questions that need the professor's input, and the student's own assessment. That is the output of `/legal-clinic:status internal`, a mode of the `status` skill in Anthropic's legal-clinic plugin (anthropics/claude-for-legal).